**Q: Why does the Claude Cookbook Slack bot bother with a thread? I'd just upload the file and run the agent inside the mention handler, then acknowledge when it's done.**

Slack retries any event that isn't acknowledged within three seconds, so acknowledging last invites retries. Bolt for Python passes an `ack` callback into every handler, and calling it tells Slack the event was received. The Slack data analyst bot for Claude Managed Agents calls `ack()` first in its `@app.event("app_mention")` handler. It then hands the slow work (file upload, session creation, streaming) to `start_analysis` on a background thread:

```python
@app.event("app_mention")
def on_mention(event, say, ack):
    ack()
    # ...read channel, thread_ts, question, slack_file from event...
    say(text="On it. Analyzing now.", thread_ts=thread_ts)
    threading.Thread(target=start_analysis, args=(channel, thread_ts, question, slack_file)).start()
```

This lets the handler return within Slack's limit.